Automations.app's Cafe24 sales and conversion plugin, titled "카페24 매출·전환율 개선 스킬 - Automations.app" in the Claude marketplace, has skills that check many parts of a Cafe24 (카페24) shopping mall. Its listing names these areas: product options and inventory, order forms and shipping, Naver Pay (네이버페이), coupons, pop-ups and application forms, email, overseas malls, and conversion measurement. The plugin consists of 10 skills in Korean.